**Q: We run maintenance on Limble. I didn't see it among Claude for Manufacturing's connectors, so how would we get our data in?**

Limble CMMS is not one of the plugin's four supported connectors, but nothing needs building. It is the worked example for Tier 1 of the custom-connector skill's access ladder, the case where a vendor already publishes an MCP (Model Context Protocol) server. Limble's hosted server is at `mcp.limblecmms.com` and is authenticated with an API client ID and secret. A Limble admin generates those credentials in Limble's admin settings, and they go into connector settings, not into the conversation. Once connected, the server gives assets, maintenance work orders, maintenance history and PM (preventive maintenance) schedules.